**`managed.require_loaded_settings` (Claude Code gateway)**

`managed.require_loaded_settings` is a gateway option introduced in Claude Code 2.1.340. It refuses requests from people whose Claude Code hasn't loaded the organization's settings. The same release expanded what the gateway writes to its audit events: they began to include sign-ins, along with the IP address and the user agent of each request.